**Q: I've been resending `download_started` on each result until the file is done, like a progress list. For quick files I send started and completed together. Anything wrong there?**

Both habits need to go. In the browser use tool (`browser_toolset_20260801`), `state_changes` in the `browser_state` block records events; it doesn't list downloads underway. Report each event a single time.

A block may also contain no more than one entry per `download_id`. When a file begins and finishes within one call, send just `download_completed`.

Watch failed calls too. A result marked `is_error: true` must never carry `state_changes`. If a download event happened while a call was failing, hold it and report it on the next result that succeeds.